**Chains 2 and 5 and the register they feed**

Inspection to CAPA (corrective and preventive action) is chain 2 in the claude-for-manufacturing plugin from Anthropic's claude-plugins-official repository, and supplier escape to alternate source is chain 5. Both are served by one row format. Each run that writes such a row triggers a rebuild of a page from the full set of rows. That page is the Quality Register dashboard, and the row format it consumes is the quality register record contract.